**When exactly does "Another organization's External Storage" force a new bucket name, and can I reuse the existing KMS key?**

For customer-owned Amazon S3 storage in Enterprise Frontier Safeguards (EFS, in beta), use a new name in three situations:

- **Test setup** still fails after you confirmed you deployed the dialog's file and retested.
- No other Anthropic organization has used this AWS account.
- It's the only failed check under **Sealed Safety Data storage** at workspace save.

The new bucket needs a key and roles of its own, so don't reuse them. Begin at **Connect storage**, because **Finish setup** keeps the AWS account and bucket name you entered. If the new bucket fails **Test setup** the same way, tell your Anthropic account team. A lone failure under **Safety Case and Transcript storage** goes to that team instead.